# Design note: the same-thread mention as Claude Tag's retry

In Claude Tag, where people work with Claude in Slack, mentioning Claude again in the thread is how a failed session start gets retried. What differs between errors is whether anything has to happen before that mention. Four messages show the range.

**Nothing to do at all.** On an Anthropic-hosted environment, "Still waiting for available capacity" is not a failure. Capacity is temporarily busy or the start is slower than usual, and the session normally begins unaided. A retry becomes relevant only if the session never starts, in which case Claude posts a "Session failed to start" message.

**Mention, with no preparation.** "Session failed to start: the session container never connected — please try again" says the compute container for the session didn't come up in time. This is transient. After a successful retry in the same thread, the session starts and Claude begins the task.

**Mention first, investigate second.** "Something went wrong starting a session. Try again in a moment." covers every start failure that lacks a more specific message. Because it is usually transient, the retry comes before any configuration change and usually clears it.

**Repair first, mention second.** "Session failed to start: the environment's setup script exited with an error" begins like the container message but calls for the opposite order. The script belongs to the environment that the scope (such as a channel or workspace) uses, and all sessions in that scope execute it at start. An admin fixes the script in the environment settings and then mentions Claude in the thread.